**Share** is the control a member of a Claude Team or Enterprise organization uses to give their own plugin to specific people. It goes missing when plugins and skills are turned off for the organization. In that case the member needs to ask an Owner to turn plugins and skills on again before sharing is possible. A missing **Share** can also mean that the plugin hasn't passed the organization's security scan.